Kenji's Ruby support bot begins each chat with a few lookup tools and should gain a refund tool only once the customer's order has been found. His workaround is to start a new conversation with a different tool list whenever the set changes.

The Anthropic Ruby SDK supports changing tools in the middle of a conversation, and the pieces came in two releases. Version 1.59.0 (2026-07-24) added tool addition and removal blocks together with `tool_change` events. Version 1.60.0 (2026-08-06) then added the beta value `mid-conversation-tool-changes-2026-07-01`.

To have the blocks, the events and the beta value all available in the SDK, Kenji should upgrade to 1.60.0 or later. The July date inside the beta's name is part of the identifier, and the SDK release that added it dates from August.